With an inference provider other than the Claude API, such as Microsoft Foundry, a self-hosted Claude Managed Agents server sends no headers holding session, agent, or environment IDs. Its credential checks lack them as well, even when the Claude API is the provider. They appear solely on Claude API model calls, and they arrive at your proxy or gateway when `ANTHROPIC_BASE_URL` points to one. Their names are `anthropic-managed-agents-session-id`, `anthropic-managed-agents-agent-id`, and `anthropic-managed-agents-environment-id`.